Priya leads security for a company on an Enterprise plan. Her engineers and analysts use Claude on their own laptops, and a colleague asks her whether the team can read back what was said in those sessions.

As of August 11, 2026, the answer is yes, in beta. On that date Anthropic announced that the Compliance API returns transcripts of Cowork and Claude Code sessions that run on users' own machines. The beta is for Enterprise organizations, which covers Priya's company. The changelog entry was titled "Compliance teams can now get transcripts of sessions on people's own machines."

To read a laptop session, Priya calls the Compliance API with the Compliance Access Key her organization already holds and pulls that session's transcript. Anthropic notes that coverage of these sessions comes with some exceptions.